Devon is putting together a one-page handout and wants it to look like something from Anthropic, with the right colors and typefaces. He doesn't want to guess at shades by eye.

The skill that fits is brand-guidelines, which is included in the Document Skills plugin in the Claude marketplace. According to its description, it applies Anthropic's official brand colors and typography. Its scope is broad as to format: it works on "any sort of artifact that may benefit from having Anthropic's look-and-feel." An artifact here is the piece being made, such as Devon's handout.

The brand in question is Anthropic's, so the colors and type that the skill applies are Anthropic's official ones. The description lists brand colors, style guidelines and visual formatting among the cues for using brand-guidelines, and Devon's request involves both brand colors and formatting.